**Dynamic workflows need a session budget**

Dynamic workflows, the Claude Managed Agents (beta) feature in which many agents work through a job's pieces in phases, require attention to spending. Every agent in a run uses tokens, so the session needs a budget. The budget's amount is expressed in cents, which means that a value of "500" stands for $5.